**A small Python program that makes thinking blocks fail**

To reproduce a prefix check failure with `claude-opus-5-6`, keep an honest history of user turns and full assistant responses, then add a system prompt only at the end and print what the Claude API dropped:

```python
client = anthropic.Anthropic()
prompts = [
    "How many positive integers below 500 have exactly 6 positive divisors?",
    "How many have exactly 8?",
    "How many have exactly 10?",
]
messages = []
for turn, prompt in enumerate(prompts, start=1):
    messages.append({"role": "user", "content": prompt})
    response = client.beta.messages.create(
        model="claude-opus-5-6",
        max_tokens=16000,
        thinking={
            "type": "adaptive",
            "block_binding": {"prefix_mismatch_behavior": "drop_block"},
        },
        system="Answer briefly." if turn == len(prompts) else anthropic.omit,
        messages=messages,
        betas=["thinking-binding-controls-2026-08-01"],
    )
    messages.append({"role": "assistant", "content": response.content})
    for entry in response.input_transformations or []:
        if entry.type == "thinking_dropped":
            print(entry.type, entry.path, entry.reason)
```

Because `block_binding` needs the beta header, the Python SDK call goes through `client.beta.messages.create` with `betas`.